**Q: Where should the shell behind Claude's bash tool actually live? I was going to spawn it straight from my web server process.**

Give it an isolated environment instead, such as a container or a virtual machine. With the Claude API bash tool (`bash_20250124`), the bash session belongs to your application, and it executes whatever command Claude asks for, so the whole session should sit inside that boundary.

The account matters as well as the location. Run the session as the least-privileged user that can do the work, meaning one with only the access the task requires. A simple command validator doesn't replace this setup: a tokenizer-based allowlist check only trips on obvious mistakes, while isolation is the real control.